A partner at a firm screens brand names for several clients and wants each client's work filed separately, with nothing from one file pulled into another.

The `clearance` skill in the `ip-legal` plugin of Anthropic's anthropics/claude-for-legal repository handles this through matter workspaces. They are off by default for in-house users, who get practice-level context. When they are enabled and no matter is active, the skill asks which matter the work is for, and she answers with a command or by saying `practice-level`:

```
/ip-legal:matter-workspace switch <slug>
```

The skill then loads that matter's `matter.md` for context and overrides, and writes outputs to:

```
~/.claude/plugins/config/claude-for-legal/ip-legal/matters/<matter-slug>/
```

It is told never to read another matter's files unless `Cross-matter context` is `on`. The setting that enables workspaces is under `## Matter workspaces` in the practice-level CLAUDE.md.